**Max page size when listing memories on Bedrock? I set `limit=100` with `view=full` and expected 100 back.**

The `limit` query parameter of List Memories (Claude API beta on Amazon Bedrock) is optional, accepts values from 1 to 100, and defaults to 20 items per page. Your request hit the exception: when `view=full`, the setting that includes each memory's content, a page holds at most 20 items. Larger pages are only possible with the default `basic` view.

The count covers both kinds of item in the response. Actual `memory` objects count toward the limit, and so do `memory_prefix` items, the rollup markers that group deeper memories when you pass `depth=1`.